`workdir` (Go: `Workdir`; `ant` CLI: `--workdir`) picks the working directory of a self-hosted Claude Managed Agents worker (beta), and the agent's skills are downloaded beneath it, at `<workdir>/skills/<name>/`. When it is unset, the worker uses the current directory; `/workspace` is not the default. Anthropic's cloud sandboxes keep skills and repositories in `/workspace`, so a worker that uses any other directory needs an updated agent system prompt that lets Claude locate the skill files.